A developer of a PHP helpdesk plugin annotates every function that handles message text so that static analysis can check it. Once the Claude API PHP SDK is upgraded to the version for API version `2026-10-21`, the imports and annotations point at names that no longer exist.

The class that describes a message's content was renamed, in both the standard and the beta form, and the PHPStan types take the new name too:

| Old name | New name |
| --- | --- |
| `MessageParam\Content` | `MessageContentParam` |
| `BetaMessageParam\Content` | `BetaMessageContentParam` |
| `ContentShape` (PHPStan type) | `MessageContentParamShape` |

The plugin therefore needs two passes. One updates the class references in imports and code, and the other updates the PHPStan annotations that mention `ContentShape`.